Contributions, withdrawals and RMDs (required minimum distributions) that are still pending get checked first, and a sell goes into the draft rebalance plan only after that. The order is explicit in the instructions Claude follows for portfolio-rebalance-review, the skill in Anthropic's Claude for Financial Advisors plugin that prepares rebalance drafts for an advisor to review.